**Q: Can I find out who made each project and when?**

Often, yes. Each row from Get Project Usage (`GET /v1/organizations/analytics/projects`, a beta Claude API endpoint that needs a Claude Enterprise plan and a `read:analytics` key) has two creation fields. `created_at` is the creation timestamp in RFC 3339 format, and it's null if no creation was recorded. `created_by` is an object with `type` (always `user_actor`), `email_address` and `user_id` (a tagged id, `user_...`). It's null if no creation was recorded or if the creator's account no longer exists, so handle null for both fields.

```json
{
  "created_at": "2019-12-27T18:11:19.117Z",
  "created_by": {
    "email_address": "email_address",
    "type": "user_actor",
    "user_id": "user_id"
  }
}
```